Knitters upload a photo of a swatch to a crafting app and type a question beside it. The developer has the picture ready to send to Claude but cannot see where the typed words belong, and considers tucking them inside the picture's dictionary.

For vision requests to the Claude API, the question is a content block of its own. The pattern in Python is one user message whose `content` list holds the image block first, then a `{"type": "text", "text": ...}` block. The layout is the same for base64 (inline data) and URL sources.

```python
import anthropic

client = anthropic.Anthropic()
response = client.messages.create(
    model="claude-opus-5-6",
    max_tokens=16000,
    messages=[{
        "role": "user",
        "content": [
            {"type": "image", "source": {
                "type": "base64", "media_type": "image/png", "data": image_data}},
            {"type": "text", "text": "What's in this image?"}
        ]
    }]
)
```

`image_data` is the base64-encoded photo. For a hosted swatch, only `source` changes, to `{"type": "url", "url": "https://example.com/image.png"}`.